**Should `ANTHROPIC_IDENTITY_TOKEN_FILE` be the mount directory or the JWT string itself?**

Neither. In a Kubernetes pod using Claude API Workload Identity Federation, it is the path of the projected token file: the mount path plus the projection's `path`. With `path: token`, it looks like this:

```yaml
env:
  - name: ANTHROPIC_IDENTITY_TOKEN_FILE
    value: /var/run/secrets/anthropic.com/token
volumeMounts:
  - name: anthropic-token
    mountPath: /var/run/secrets/anthropic.com
    readOnly: true
```

The pod also sets `ANTHROPIC_FEDERATION_RULE_ID` (`fdrl_...`), `ANTHROPIC_ORGANIZATION_ID` (a UUID), `ANTHROPIC_SERVICE_ACCOUNT_ID` (`svac_...`) and `ANTHROPIC_WORKSPACE_ID` (`wrkspc_...`). The workspace variable is required when the federation rule covers multiple workspaces. With these in place, the Anthropic SDK reads the token from disk on every exchange and refreshes the access token automatically.